`ANTHROPIC_BASE_URL` set to a custom value, such as a gateway, affected context size differently from Claude Code 2.1.285 (September 29, 2026). That release changed these sessions to use the 1M context window of models that have one: Opus 4.7+, Sonnet 5+ and Fable. If the gateway stops at 200K, run this in the session:

```
/autocompact 200k
```